Every Monday, a database coordinator at a university foundation exports a spreadsheet of gifts from Raiser's Edge NXT and pastes pieces of it into Claude. By Wednesday the numbers are stale, because new donations have arrived since the export. The Blackbaud connector removes that copy-and-paste routine. It fetches current information directly from Raiser's Edge NXT, so Claude's answers draw on real-time data instead of an old file. The integration relies on Claude's ability to use remote connectors, and it is found by searching for Blackbaud in Claude's connectors directory. After connecting, the coordinator can ask about a donor's recent gifts or an event's funds raised and skip the export. Claude reaches only the records that the coordinator's Blackbaud account authorizes.